A developer at a freight company runs a Claude agent on Amazon Bedrock to sort customs paperwork. To see what happened in a run, she has been copying every message into her own database table, and the table misses anything her code forgot to save.

Managed Agents sessions on Amazon Bedrock already expose this history. The beta List Events endpoint takes one path parameter, `session_id`, which names the session to read:

```http
GET /anthropic/v1/sessions/{session_id}/events
```

The response holds a `data` array with the session's events. An event is one entry in the session, such as a `user.message` or an `agent.tool_use`. The array is ordered by each event's `processed_at` timestamp. With no other parameters, the request returns all event types in chronological order, up to 1000 per page.